A veterinary-supply wholesaler has an ordering agent and a product-description agent, and the developer has started a spreadsheet to tally their tokens by hand, assuming agent runs are counted somewhere apart from ordinary API traffic.

The spreadsheet isn't needed. Session usage from Claude Managed Agents (beta) counts toward the organization's totals on two Claude Console pages: Usage, at `platform.claude.com/spending/api-usage`, and Cost, at `platform.claude.com/spending/cost`. Adding session figures on top of those totals would count them twice.

To compare the two agents, the developer opens the **Usage** page and sets **Group by** to **Agent**, which splits token usage per agent. For the same kind of breakdown in code, the Usage and Cost Analytics API groups session usage by `agent_id` or `session_id`.